**Do cloud sessions need a stored key for GitHub?**

Working with GitHub from a Claude Code cloud session takes no network secret (an API key or token saved on the environment), since the GitHub proxy handles that authentication. A secret added for GitHub would never be attached. The same holds for Claude Code's telemetry export, even if your OpenTelemetry collector requires a credential, and for traffic to some CDNs. Those CDN requests bypass the component that attaches secrets, which is Anthropic's agent proxy.